**Capping how many RBAC Roles are fetched**

By default, the Anthropic Terraform provider (public beta) fetches every item when a configuration reads the `anthropic_beta_rbac_roles` data source, which lists RBAC (role-based access control) Roles. To put a ceiling on that count, for example at most 10 roles, the configuration supplies a number. A value of 0 does not mean an empty result; it fetches all items, just as omitting the argument does. The argument for this purpose, and the only optional one that the data source has, is `max_items`.

```hcl
max_items = 10
```